**Weighing each tool result before the next step**

After a lookup comes back, an agent often needs to decide what the result means before it makes another call. The Claude API supports this: on a model such as Claude Sonnet 5.5 (`claude-sonnet-5-5`), Claude can reason in the gap separating two tool calls, which lets it consider the task one step at a time. The capability comes from thinking, a stable feature for reasoning ahead of a response, used inside a tool loop. To pace the whole loop, a task budget tells Claude how many tokens it has, as a target and not a cap.